How can a newer web fetch version run without dynamic filtering? The question matters because web fetch is Zero Data Retention eligible (restrictions apply to Covered Models), yet versions from `web_fetch_20260209` onward use code-based filtering of fetched content and so fall outside Legacy ZDR and EFS ZDR by default. The filtering is turned off by one field on the tool definition in a Claude API request, `"allowed_callers": ["direct"]`, shown here in Python:

```python
tools=[{"type": "web_fetch_20260209", "name": "web_fetch", "allowed_callers": ["direct"]}]
```